**I assumed blocking public CDNs like unpkg would only make Claude artifacts look plainer, the way blocking Google Fonts does. Is that the case?**

No, the two cases differ. When the Google Fonts hosts are blocked, an artifact in Claude Desktop or claude.ai switches to fallback typefaces. A blocked JavaScript library has no fallback, so whatever part of the artifact depends on it doesn't work. A chart drawn by a charting package from a blocked host is one example. The library hosts are `cdnjs.cloudflare.com`, `cdn.jsdelivr.net`, `cdn.tailwindcss.com`, `code.jquery.com`, `unpkg.com` and `cdn.plot.ly`, and artifacts can't load libraries from any other external host. If you go ahead with the block, make it a fast rejection so the request fails at once.